**Q: Since Claude connects to Health Connect on Android, I can have it log a workout or fix a wrong entry, right?**

No. Claude's access to Health Connect, Android's central platform for health and fitness data, is read-only. Claude can read your health data, but it cannot write new entries or modify existing ones, so logging and corrections have to happen outside Claude.

With that read access, Claude can analyze your data, help you understand fitness patterns, track progress toward goals, and display trends in native charts. These health features are in beta on Pro, Max and Ultra plans only, need Android 14 or later, and are currently limited to users in the US.